**Drafting decks, docs, and email inside the Office apps**

"I want to turn a document into a slide deck" is a job done in the Office apps, as is drafting a doc or an email there. For that, Claude has to be available within PowerPoint, Word, Outlook, and Excel, giving answers that draw on the organization's own documents. The product that places Claude in those apps is Claude for M365.